**Q: I'm new to Claude Platform on AWS. I'd like a monitoring script to look at the work items in a Managed Agents environment and see the stats, without letting it process anything. What should I grant?**

Give the script the IAM action `aws-external-anthropic:GetEnvironment`. Three work-viewing routes depend on it: `GET /v1/environments/{id}/work`, `GET /v1/environments/{id}/work/{work_id}` for a single item, and `GET /v1/environments/{id}/work/stats`.

Leave out `ProcessEnvironmentWork`. That separate action is the one behind polling (`GET /v1/environments/{id}/work/poll`) and the `POST` routes for ack, heartbeat and stop, so a principal limited to `GetEnvironment` can inspect work but cannot make those calls.